Anneli maintains a data-cleaning library alone and is the only person who can push to its GitHub repository. She would like merges blocked until the right approvals exist, and she assumes that picking the option where Claude can approve will cover her.

She is looking at Claude Approvals, a GitHub pull request check that reports who still has to approve. It has two starter policies, "Let Claude approve when Code Review passes" and "Keep two people on each change". Before enforcing either one, which lets the check block a merge, a repository needs two people with write access.

The reason is a rule that both starter policies share: a change under `.claude/` requires two people. The policy file itself, `.claude/approvals.yml`, lives in that folder, so editing the policy also takes two. Anneli should give a trusted collaborator write access first and enforce afterward.